**I'm pretty new to this and just want to get claude-cookbooks running locally so I can fix a notebook. What do I actually type?**

Start by installing uv, the package manager that the Claude Cookbooks CONTRIBUTING.md recommends. Use either the install script or Homebrew:

```bash
curl -LsSf https://astral.sh/uv/install.sh | sh
# or
brew install uv
```

Then clone the repository and move into it:

```bash
git clone https://github.com/anthropics/claude-cookbooks.git
cd claude-cookbooks
```

Finally, build the development environment. The uv command creates a virtual environment and installs the dependencies; the pip command is the alternative for people who prefer pip:

```bash
uv sync --all-extras

# Or with pip:
pip install -e ".[dev]"
```

You need only one of those last two commands.